Starting a vote just before a freeze does not lock in the looser rules for an MCP (Model Context Protocol) specification change. What counts is the date the vote concludes, and then the date of the merge, since approval grants no exemption from whichever freeze is active at merge time. A change landing after hard freeze, one month before release, needs to meet the emergency criteria plus a full Core Maintainer vote. SEP-3398, accepted on 2026-10-14, therefore requires scheduled votes to finish and pass before the soft or hard freeze that applies to them.